**Q: A colleague told me the password option in `ZoomMtg.join()` really has a capital W in the middle. Is that true, or a typo?**

Your colleague is right. In the Zoom Meeting SDK's Client View (the full-page web UI), the field is spelled `passWord`, and the Zoom plugin's `build-zoom-meeting-sdk-app` skill in anthropics/knowledge-work-plugins flags it with the comment "Note: camelCase with capital W". The skill's example passes `sdkKey`, `signature`, `meetingNumber`, `userName` and `passWord`, plus `success` and `error` callbacks. The signature is to be generated server-side.

```javascript
ZoomMtg.join({
  sdkKey: 'YOUR_SDK_KEY',
  signature: 'YOUR_SIGNATURE',  // Generate server-side!
  meetingNumber: 'MEETING_NUMBER',
  userName: 'User Name',
  passWord: '',  // Note: camelCase with capital W
  success: function(res) { console.log('Joined'); },
  error: function(err) { console.error(err); }
});
```